Claude Fable 5.2, Claude Fable 5.1, and Claude Fable 5 are Anthropic models offered on every paid Claude plan: Pro, Max, Ultra, Team, and Enterprise. None of the three is available on the Free plan. Within any one plan, the three Fable versions are treated alike. On Max, for example, all three are a standard part of the plan, while on Pro all three run on pay-as-you-go usage credits, which pay for usage beyond what the plan includes.